The Etherscan connector for Claude comes with an interactive dashboard, which is optional. The dashboard renders results as a visual card, and it does so for four kinds of result: wallet, transaction, token and contract. The connector itself gives Claude read-only access to onchain data across 60+ EVM chains through the Etherscan API V2.